**`CLAUDE_CONFIG_DIR` and `CLAUDE_CODE_TMPDIR` in Claude Desktop local sessions**

`CLAUDE_CONFIG_DIR` and `CLAUDE_CODE_TMPDIR` are exceptions to the usual way of setting variables for local sessions in Claude Desktop's Code tab. Instead of adding them to a saved environment, set them where a dev server variable would go:

- **macOS and Linux**: export them in your shell profile.
- **Windows**: add them to your user or system environment variables.
- **Any platform**: save them in the local environment editor, if you can open it.

Quit and reopen Desktop when you're done.